**GitOps shop here, nobody runs `helm upgrade` by hand. Once the stored tunnel domain is gone, how does setup get triggered under Argo CD?**

Start a full sync, and leave `setup.force` out. For a Claude Enterprise MCP tunnel with a server certificate that setup issues, the full sync replaces the `helm upgrade` command with `--set setup.force=true` that plain Helm installs run.

Start the sync immediately after removing the stored domain, since new pods can't start until setup passes. By this point, automated sync should already be off, and `setup.skip` should be recorded and set to `false`. If setup fails, correct the error and sync again. On a research preview tunnel in claude.ai, these steps apply only on release 3.0.0 or later.